A link on a carousel card written as `<a target="_blank">` will not open from an MCP app widget, and a script that calls `window.open` fails too: the sandbox around the widget blocks both. A widget that sends the user to an outside page has to go through its `App` instance instead. The method for this, named in the widget-templates reference of the `build-mcp-app` skill (mcp-server-dev plugin, anthropics/claude-plugins-official), is `app.openLink`.